The database behind a conference-slides archive stores only web links to each slide's figures. Its maintainer wants short descriptions for screen readers and has started writing code to fetch every figure, hold it in memory and encode it before asking Claude.

That code is unnecessary in the Claude API C# SDK, because an image can be referenced by its address. An `ImageBlockParam` accepts a `UrlImageSource`, whose `Url` property holds the link:

```csharp
new UserMessageParam
{
    Content = new List<ContentBlockParam>
    {
        new ImageBlockParam { Source = new UrlImageSource { Url = "https://example.com/chart.jpg" } },
        new TextBlockParam { Text = "Describe this figure in one sentence." },
    },
},
```

The message goes in `Messages` on `MessageCreateParams` as usual. `Content` needs the explicit `new List<ContentBlockParam>`; a bare `[...]` there produces compiler error CS9174. For figures kept only on disk, `Base64ImageSource` carries the data inline instead.